# Prompt review: three Claude Tag requests, tightened

A teammate drafted three Slack messages for Claude Tag, which reviews documents in a connected tool when mentioned as `@Claude`. The team's criteria are a review checklist, a data-handling policy and a filing list. All three are acceptable as they stand, because Claude Tag can review against whatever standard a team already uses. The drafts themselves needed work.

**Draft 1:** "@Claude is the launch doc OK?" This names no checklist and asks for nothing that can be verified. The revision names both documents and requests the supporting section, which lets a reader open what Claude read:

```text
@Claude review the launch announcement doc against the review checklist, and post one finding per item: met, not met, or unclear, plus the section you based each call on.
```

**Draft 2:** "@Claude look over the vendor documents." The folder and the policy are both unstated, and the output has no shape. One table row per document puts a boundary on the work and makes the result checkable:

```text
@Claude go through each document in the vendor-docs folder and check it against the data-handling policy. Post a table with one row per document: what it covers, what's missing, and anything unclear.
```

**Draft 3:** "@Claude check the filings." Claude should be pointed at the list and at the place where the filings live. With both named, the search is scoped to the documents that matter:

```text
@Claude work through this week's filing list in the shared folder. For each item, find the matching filing, check it against the list's criteria, and post its status and what's missing.
```